Ten candidate rules, ten preview calls, ten verdicts: that is the ratio when Claude validates proposed TRES Finance rollup rules. Every candidate is handled individually and receives its own `subTransactionRollupRulePreview` call (Check 1 of the `tres-rollup-review` skill), followed by that skill's Check 2 and Check 3. The result for each is PASS, DROP or FIX, recorded with exact counts of sub-transactions and parent transactions. The procedure is the quality gate in the tres-rollup-rules skill of the TRES Finance plugin for Claude Code.